Reviewing a peer comparison before a committee meeting, a senior analyst wants to see at a glance which cells were typed in and which were calculated. The default formatting of the comps-analysis skill in Anthropic's anthropics/financial-services repository makes that distinction through text color. The skill teaches Claude to build comparable company analysis spreadsheets, and in their white data rows it uses blue text for hardcoded inputs and black text for formulas.

A hardcoded input is a raw value entered directly, such as revenue, EBITDA or share price. A formula is a derived value, such as a gross margin written as `=E7/C7`. The revenue figure would therefore appear in blue and the margin computed from it in black. This is a suggested default, so it gives way when the user's stated preferences or an uploaded template call for something different.